**Does archiving a Managed Agents session just return a success flag?**

*I assumed the archive call would give back something like `{"ok": true}`. My parser is written for that. Am I right?*

No, you should change the parser. In the Claude API's Managed Agents beta, `POST /v1/sessions/{session_id}/archive` (the Archive Session endpoint) responds with a full `BetaManagedAgentsSession` object. That object represents a Managed Agents session, and its `type` field has the value `"session"`. An abbreviated 200 response looks like this:

```json
{
  "id": "sesn_011CZkZAtmR3yMPDzynEDxu7",
  "status": "idle",
  "title": "Order #1234 inquiry",
  "type": "session"
}
```

The real payload holds many more fields, including the agent, resources and usage, so parse it as a session object.